Keeping agents off `main` while giving them their own area on GitHub takes a short piece of configuration in self-hosted Claude Managed Agents. The goal is that a branch like `agent/fix-tests` is writable and `main` isn't. In the server's settings file, this YAML achieves it:

```yaml
git:
  allowed_hostnames:
    - github.com
  allowed_push_refs:
    - refs/heads/agent/
```

Every branch under `agent/` is then open to pushes, force pushes among them. A force push can wipe out history, so protect important branches on the Git host, the only place where one can be blocked.